**How to Review and Adjust Your product-legal Configuration**

The product-legal plugin in Anthropic's claude-for-legal repository stores its settings in a "Product Counsel Practice Profile" produced by the cold-start-interview skill.

**Use the close of the interview.** Claude is instructed to show you the calibration table for confirmation, prompt you to connect a research tool, propose a first pass on this week's launch calendar, offer the launch-watcher agent (it watches the launch tracker and flags items likely to need review), and tell you how to change the configuration.

**Open the file for a quick change.** The profile is plain text, readable and editable at:

```
~/.claude/plugins/config/claude-for-legal/product-legal/CLAUDE.md
```

Its headings run in this order: Who we are, Who's using this, Available integrations, Outputs, Launch review process, Review framework, Risk calibration, Marketing claims, Escalation, Connected systems, Seed reviews.

**Start with the usual settings.** The skill names the risk calibration tables, the review framework categories and the escalation matrix as the ones people tune most, and says the fix for an overly cautious, overly loose or wrongly framed review is usually in this configuration.

**Re-interview in full** with this command:

```
/product-legal:cold-start-interview --redo
```

**Re-check what is connected** with this one:

```
/product-legal:cold-start-interview --check-integrations
```

**Know the fallbacks.** The profile tracks three integrations and says what happens when each is unavailable. If the launch tracker (Jira, Linear or Asana) is missing, you paste or link product requirements documents for every review. If document storage (Drive or SharePoint) is missing, memos are saved locally and seed documents, your past launch reviews, are pulled manually. If Slack is missing, triage replies appear inline and are not posted.